**`!fast` in Claude Tag**

`!fast` is the Claude Tag command in Slack that controls fast mode, a setting that delivers faster output at a higher cost per token.

```text
@Claude !fast
@Claude !fast off
```

The first form turns fast mode on, and `@Claude !fast on` is equivalent to it. The second form returns to standard speed. The command accepts nothing else: if other text follows `!fast`, Claude treats the whole message as an ordinary prompt and doesn't run the command.